**Q: We have one entity on US GAAP and another on IFRS. Can one TRES Finance report handle period-end mark-to-market for both, and when should I run it?**

The Revaluation report supports both US GAAP and IFRS standards. Generate it at period-end to produce mark-to-market journal entries, as advised by the catalog in the `tres-report-advisor` skill of the TRES Finance plugin for Claude Code. Beyond period-end mark-to-market, its listed use cases are impairment testing (ASC 350), fair value reporting (ASU 2023-08) and the IFRS revaluation model (IAS 38). An Accounting Standard column is among its key columns. For lot-level detail, the catalog points to Cost Basis Stack Per Wallet as the related report.